Extra warnings for `localhost`-only redirect URIs are recommended (SHOULD) for authorization servers under the 2026-07-28 Model Context Protocol (MCP) authorization rules, and demanding additional attestation mechanisms is permitted (MAY) as a way to strengthen security. Both measures address the same gap. Impersonation of a `localhost` URL is not stopped by the metadata document alone, which is a limitation of Client ID Metadata Documents.